Many customers in regulated industries, such as financial services and healthcare, need to prevent AI misuse and still control where their data is stored and who can access it, according to Anthropic. More than 100 customers, along with cloud partners including AWS, took part in developing an answer to that need. The result stays compatible with zero data retention (ZDR) and detects sophisticated misuse at a level Anthropic describes as state-of-the-art. It is named Enterprise Frontier Safeguards, or EFS.